A network engineer at a logistics company built a firewall allowlist so that developers could run Claude Code in the terminal. It worked well. Months later, the operations staff asked to use Claude in a window on their laptops and in their browsers, and the engineer assumed the existing rules would be enough.

That allowlist was written for the standalone Claude Code CLI, and the graphical apps need more. The Claude Desktop app, and claude.ai when opened in a browser, fetch both their application code and user content from Anthropic CDN (content delivery network) hosts, which sit outside the CLI's host list. Before rolling out either app, the engineer should add those CDN hosts to the allowlist. They include `assets-proxy.anthropic.com` and the `*.claudeusercontent.com` origins. If `claude.ai` is allowed while these stay blocked, the apps can fail to load.